Two of the settings that clash with `max_tokens: 0` need no checking when building a prompt cache keep-alive for Claude Fable 5.2, Claude Fable 5.1, Claude Mythos 5.2 or Claude Mythos 5.1. The keep-alive repeats an earlier request to refresh a cache entry, and an earlier request carrying either setting would have failed with a 400 on these models anyway. Those two settings are forced `tool_choice` and `thinking.type: "enabled"`.